Prior authorization is one of the use cases on Anthropic's healthcare solutions page for Claude. The page states the problem this way: "Prior authorization reviews take hours of cross-referencing while patients wait." Anthropic lists three things Claude does in response. It flags gaps in the documentation, it catches who has been overlooked, and it drafts requests that are ready for review.